**Does "append and resend" still apply once Resumable Messages is on?**

*A teammate says a paused advisor turn is always resumed by re-posting the assistant message. We're about to enable Resumable Messages.*

Your teammate is describing requests that don't use that feature. When a Messages API request with Claude's advisor tool enables Resumable Messages, a response that stops with `stop_reason: "pause_turn"` is continued with its resumption token. Sending a continuation that enables Resumable Messages but carries no token can return a 400 error, so store the token and use it. Both features are in beta. One side effect matters for cost: when you resume with a token, the advisor's `max_uses` cap applies to each request, so the whole turn can exceed that number of calls.